**Collect the whole turn before handling client tools**

A turn on the Claude API might emit one tool call, pause, resume, and emit another. Looking at the last response alone would miss the first call. With the Resumable Messages beta, the client appends the last response's blocks to the turn's `assistant` message and keeps earlier calls in view. In Python, on parsed JSON:

```python
assistant_message["content"].extend(response["content"])
calls = [b for b in assistant_message["content"] if b["type"] == "tool_use"]
```

This handling applies when the response has no `available` token and its `stop_reason` is `tool_use`.